**Worked example: sizing a batch launch on Claude Managed Agents**

A team plans a job on Claude Managed Agents (beta) that creates 900 sessions, retrieves each one once, updates 120 environments, and uploads input documents with the Files API. How long do the request limits make it take, assuming nothing else in the organization is calling these endpoints?

**Session creation.** Create operations on Agents, Sessions and Vaults are limited to 300 requests per minute per organization. The 900 creates need three minutes of allowance.

**Session retrieval.** Retrieval is a non-create operation, and those have a ceiling of 600 requests per minute for the same resources. The 900 reads need a minute and a half of allowance.

**Environment updates.** Any Environments call counts toward 60 requests per minute per organization, so 120 updates take two minutes' worth. No more than 5 can run concurrently, which rules out firing them all in parallel.

**Uploads.** The Files API, like the Skills API, uses standard tier-based rate limits, so those uploads are sized separately.

**Inference.** Once the sessions run, model inference draws from the organization's regular ITPM/OTPM limits (input and output tokens per minute). These token limits are distinct from the request caps computed above.

**If the job overshoots.** The API answers HTTP 429 with `rate_limit_error` as the inner error type. A `retry-after` header gives the wait in seconds. With an Anthropic SDK, the header is read and the request retried automatically, while a raw HTTP client has to read the header and pause for itself.